**So Notability has proved that using Learn makes students more engaged?**

Not quite proved. Notability's own analysis found a pattern: students who use Notability Learn, the app's Claude-powered study layer, by viewing summaries and answering questions, stay with the app longer. They spend 90% more time in Notability, and their quiz accuracy climbs the more they study with Learn. Matt Todd, Senior Engineer at Notability, attached a caveat to those results: "Students who reach for Learn are already more motivated than the average note-opener." The figures compare groups that differed in motivation to begin with.